**Four points where end-customer ZDR setup needs the account team**

A Claude Platform vendor whose customers ("end customers") apply to Anthropic for zero data retention (ZDR) on Covered Models does most of the setup itself. In four situations during setup the next move is to ask its Anthropic account team.

**No Legacy ZDR arrangement.** The organization that serves end customers needs one, because the arrangement is what provides ZDR. The Platform Zero Data Retention terms only extend it to the Covered Models they cover, and Anthropic's approval sets which end customers can use ZDR on those models. Ask right away if the arrangement is missing.

**No suitable organization for user profiles and enrollment links.** Look for one that is on the Claude API, has **Customer use** set in the Verification Portal, and is without HIPAA readiness. Start with the organization that serves end customers, since it is usually the one. Ask if none fits.

**The terms don't show in the portal.** After traffic is separated into workspaces, an admin who can accept the terms accepts the **Platform Zero Data Retention terms** in the Verification Portal. Don't accept the Enterprise Frontier Safeguards terms in their place, since those don't replace them. Ask if the ZDR terms are absent.

**A `404` that persists.** When creating an enrollment link (the link an end customer applies from) returns `404`, work through your own checks before asking. Verify the user profile ID, confirm that the terms were accepted, confirm the **Customer use** setting, and allow a few minutes for access to arrive. Ask if the error continues.